Noor builds an internal desktop tool that runs Claude Code inside it for her company's data analysts. She wants every session launched from her tool to carry extra policy, and her first idea was an installer that rewrites each analyst's personal configuration file.

An application like hers is an embedding host, and embedding hosts can supply additional managed policy through the SDK `managedSettings` option. Managed policy belongs to the tier that organizations use for centralized control. Noor passes her policy through `managedSettings` and leaves the analysts' files alone.

That policy can include permission allow rules, which pre-approve specific Claude Code actions, unless the admin sets the `allowManaged*Only` locks. Noor should ask her administrator whether those locks are set before counting on her allow rules. There are also conditions on when embedder policy applies at all, which she should confirm for her deployment.